Does choosing an AWS route to Claude rule out shell command support? It does not: Amazon Bedrock, Amazon Bedrock (bedrock-runtime) and Claude Platform on AWS all offer it. So do the Claude API, Microsoft Foundry, and Claude Models on Google Cloud in both the Anthropic managed and Google managed forms. The feature is the bash tool, used through the Messages API and available on every model, with the developer's application running the commands that Claude requests.